A choir director asks Claude in Claude Duet for Mac for the phone number of her accompanist, which is saved in her Mac's address book. Claude already adds rehearsals to her calendar, so she expected this to work too and starts hunting for a missing setting.

There is no setting to find. Looking up people in the Mac's contacts isn't in Claude Duet for Mac yet. Calendar and Reminders, available on Pro, Max, and Ultra plans in the United States, cover events and reminders, and they don't extend to contacts.

For now she looks the number up herself. If she wants Claude to work with it, she can type it into the chat, or share a file by attaching it, dropping it in, or opening it with the app.